When a Claude Enterprise administrator wants a member's sessions closed on every browser and device at once, a single request does it. That same request revokes the member's trusted devices, which are the phones, computers, and browsers registered for sensitive actions, so each one needs a fresh registration. The request is the member sign-out call of the Admin API, `POST /v1/organizations/users/{user_id}/sign_out`. It is in beta for Claude Enterprise organizations and needs the header `anthropic-beta: admin-user-sign-out-2026-10-08`.